**Six wrong assumptions about outcomes in Claude Managed Agents**

In the Claude Managed Agents beta (header `managed-agents-2026-04-01`), a `user.define_outcome` event gives a session a target and a rubric, which is a markdown list of scoring criteria. The beliefs below are all mistaken.

*"The agent waits for a message telling it to begin."* Receipt of `user.define_outcome` is the trigger. Work starts at once, and no additional user message event is needed.

*"Starting an outcome always takes two requests."* One is enough. Put a single `user.define_outcome` event in the create request's `initial_events` parameter, and that call creates the session and starts the work. Java and PHP spell the parameter `initialEvents`, while C# and Go spell it `InitialEvents`.

*"Grading happens in the agent's own context."* The harness automatically provisions a grader that evaluates the artifact against the rubric in a separate context window. The separation prevents the main agent's implementation choices from swaying the result.

*"I can set any iteration limit I like."* The `max_iterations` field tops out at 20. It is optional and falls back to 3.

*"Without a rubric in hand, I have to invent criteria from nothing."* Show Claude an artifact known to be good, ask for an analysis of what makes it good, and shape that analysis into a rubric. The results are often better than those from criteria written with no example.

*"Transcripts vanish when the work ends."* Sessions are stateful resources whose transcripts persist until you delete them. The feature is not eligible for zero data retention (ZDR), except for self-hosted Managed Agents under Legacy ZDR.